Claude's current tokenizer, which arrived with Claude Opus 4.7, packs fewer words into a given token count than the one before it. On the current tokenizer, 1M tokens comes to roughly 555k words or 2.5M Unicode characters. Models released before Opus 4.7 fit about 750k words in 1M tokens. For a smaller window, 200k tokens corresponds to roughly 150k words.